Whichever of the large clouds a company already builds on, it has a listed route to this model. AWS users have three: Amazon Bedrock, Amazon Bedrock (bedrock-runtime), and Claude Platform on AWS. Google Cloud users have two, since Claude Models on Google Cloud comes in a Google managed form and an Anthropic managed form. Microsoft Foundry is the sixth platform and the Claude API is the seventh. Together these make up the availability of Claude Sonnet 5.